**Snapshot: the edited artifact in full**

The snapshot step of the `/claude-api hillclimb` loop copies the complete post-change artifact into `vN/`, the directory for round N. The artifact is whatever is being iterated on to improve the Claude-powered app: a system prompt, a skill file (saved, for example, as `vN/skill.md`) or something else. With that copy in place, each round can be inspected by itself, and nobody has to replay earlier patches to learn what the text was.